**Q: Where does m5-onboard look for the esptool executable on each OS?**

The m5-onboard skill, from Anthropic's cwc-makers plugin, checks whether `esptool` is importable with `importlib.util.find_spec("esptool")`. As a backstop, it also searches for the esptool binary in one location per operating system:

- On macOS it searches `~/Library/Python/*/bin/`.
- On Linux it searches `~/.local/bin/`.
- On Windows it searches `%APPDATA%\Python\Python3XX\Scripts\`.

The Windows directory is where `pip install --user esptool` places the executable. Because `detect.py` looks there directly, the skill still works when that directory isn't on PATH.